Fewer reported findings from the same depth of investigation, particularly on lower-severity bugs, is a pattern that can trace back to wording in the code-review prompt. Phrases like "don't nitpick," "be conservative," and "only report high-severity issues" set a reporting bar, and bugs that were found but judged to fall under it may go unmentioned. The typical result is higher precision, while measured recall can drop. Claude Opus 4.8 can show this behavior because it might apply such instructions more faithfully than earlier models.